A team whose SDK already retries refusals through the client-side fallback middleware can't also have the Claude API retry the same request on the server. The same restriction holds for a request sent through batch processing and for one that carries a fallback credit token. All three are incompatible with server-side fallback (beta, Messages API), so none of them can be used on a request that sets `fallbacks`.